Someone halfway through a spoken conversation with Claude may want a different model for a harder question. There is no need to end the conversation, because tapping or clicking the model selector while in voice mode makes the switch. The choice is made at the level of the model name, for example Opus or Haiku, with no particular generation to select. Anyone looking for Claude Fable will find that voice mode in the Claude apps does not currently offer it.